**Lab exercise: make Claude Fable 5.2's progress updates visible**

*Objective.* Learn to separate a model that wrote little from a client that hid what the model wrote.

*Background.* Between tool calls, Claude Fable 5.2 writes progress updates that say what it found and what it is doing next. On the Claude API they come back as `thinking` blocks, and the `thinking.display` setting controls whether those blocks carry text.

**Step 1.** Run a multi-tool task with `thinking.display` at its default, `"omitted"`. Log the type and text of every block. The `thinking` blocks are empty, which explains why a client that renders only `text` blocks can look silent for a whole agentic turn. Confirming that the client receives updates is the first check whenever an agent seems quiet.

**Step 2.** Repeat the task with this value. It is in beta and needs the `thinking-display-updates-2026-08-18` header.

```text
display: "updates"
```

You receive a short summary of each progress update.

**Step 3.** Repeat once more with the other value that exposes updates.

```text
display: "summarized"
```

The response now carries the updates along with summarized reasoning.

**Step 4.** Change the client so that it renders every non-empty `thinking` block between tool calls, then rerun the task.

**Step 5.** Look for gaps that remain. Claude Fable 5.2 sometimes produces little user-facing text over long sequences of tool calls, and it may begin its first tool call without announcing what it is about to do.

*Discussion question.* For which product would you work harder to close those gaps: a nightly batch job or a live pair-programming panel? Frequent updates matter most in interactive settings, so the panel comes first.